A developer looking for where a WinForms app meets the native Zoom Video SDK should open `ZoomSDKManager.cpp`, the native-to-managed bridge, and `ZoomSDKManager.h`, which defines the managed class. Both files belong to the C++/CLI project `ZoomVideoSDK.Wrapper`. The UI and event handlers live in `MainForm.cs`, startup happens in `Program.cs`, and the high-level C# wrapper is `ZoomSDKInterop.cs`, all inside the C# project `ZoomVideoSDK.WinForms`. Together these two projects make up the WinForms side of `videosdk-windows-dotnet-desktop-framework-quickstart`, the sample described by the Zoom plugin's Video SDK Windows UI Integration Guide in Anthropic's knowledge-work-plugins repository.